**A second look at the path before file access**

Between the moment Claude Code approves a path against its permission rules and the moment a tool uses it, the path could start pointing somewhere else. Claude Code therefore re-confirms where the path resolves when the file is opened or the search starts, and declines the read, write or search if it can't verify the approved location. Normally you do nothing, because the operation never ran and Claude sees the outcome in the tool result, worded like `Refusing to read /path/to/file: its symlink resolution changed after permission was checked`.